While cleaning up a Windows workstation, Aisha from desktop support finds a private key that the user says he never made. He connects to a remote server from Claude Desktop with a PuTTY key.

The file is Claude Desktop's converted copy. Because `ssh` can't read PuTTY `.ppk` files, Claude Desktop 18.35363.0 or later can give it a copy in OpenSSH format for SSH remote sessions. The app keeps that copy in the `ssh\ppk-keys` folder of its application-data directory for as long as a saved connection names the `.ppk` file. Only the user, SYSTEM, and Administrators can open it.

Protection follows the original key. If the key has a passphrase, the copy is encrypted with the same passphrase. If it has none, the copy isn't encrypted.